**What does the Synapse.org integration actually let Claude do?**

*I saw Synapse.org listed among the connectors for Claude. Who makes it, and what would a biomedical researcher get from it?*

The integration comes from Sage Bionetworks, and it gives Claude three abilities. Claude can help you discover biomedical data across all of Synapse, it can show you how projects are structured, and, for authorized users, it can retrieve information on their data assets. Access follows each project's own controls, so some data are public while others need approval from Synapse's governance team first. A typical first request is "Search Synapse for single-cell transcriptomics datasets."